**Supporting file names in a Claude Code plugin**

Supporting files are the scripts, documentation and configuration that accompany a Claude Code plugin's components. Anthropic's plugin-structure skill gives each kind a naming rule. Scripts get descriptive kebab-case names (lowercase with hyphens) and appropriate extensions, like `validate-input.sh` and `generate-report.py`. Documentation uses kebab-case markdown files, like `api-reference.md`. Configuration files keep their standard names: `hooks.json`, `.mcp.json` and `plugin.json`.